`sessions.retrieve` can fail inside a Claude Managed Agents webhook handler for two different kinds of reason, and the setup guide for the Linear quickstart in anthropics/claude-quickstarts treats them differently. Catch 404 and 403, it says, and only those: sessions created under other API keys in the same Anthropic workspace aren't readable by your key. A 429 or a 5xx response is a real failure, and it should be retried.